**Identifying the project: number, not ID**

When you ask the Claude API for a Google Cloud project's data controls (its encryption keys and storage buckets for Claude on Google Cloud's Agent Platform), identify the project by its number. The project ID is the wrong value for this purpose. A number like `123456789012` goes into the path of the beta endpoint Get Google-Managed Project Data Controls, `GET /v1/organizations/providers/google/projects/{project_number}/data_controls`, filling the path parameter called `project_number`.